Name ID (under Service provider details) and the source of the email attribute (under Attribute mapping) are the two settings in the Claude SAML app that change during an email domain move under Google Workspace SSO without directory sync (SCIM). The admin switches both from Primary email to a custom user attribute holding each person's Claude account address. Both values need to stay the same for each user when the primary email changes, so the two settings remain in place afterward.